**What HubSpot returns for companies and contacts by default**

Five properties come back for a HubSpot company when none are requested: `hs_object_id`, `createdate`, `hs_lastmodifieddate`, `name` and `domain`. A contact yields six, namely `hs_object_id`, `createdate`, `lastmodifieddate`, `email`, `firstname` and `lastname`. Because the response holds only these defaults, the hubspot-api skill in Anthropic's claude-tag-plugins repository recommends that real usage always spell out the wanted fields with `properties=`.

```
GET /crm/v3/objects/contacts?properties=email,phone,jobtitle
```